**`GOOGLE_APPLICATION_CREDENTIALS` in a Claude Code GitLab job**

`GOOGLE_APPLICATION_CREDENTIALS`, when set to the Workload Identity Federation credential configuration file, makes that configuration available to Claude Code through Application Default Credentials. This applies to GitLab CI/CD jobs (a beta integration) that use Google Cloud's Agent Platform. The example job exports the variable in `before_script`, signs the gcloud CLI in with the same file, and selects the project:

```yaml
- export GOOGLE_APPLICATION_CREDENTIALS=/tmp/cred.json
- gcloud auth login --cred-file=/tmp/cred.json
- gcloud config set project "$GCP_PROJECT_ID"
```